**The `about to read` notice after a host is denied**

`about to read` is wording from a Claude Code notice saying that it is about to read a code host's web API during `/ship` or `/steward`. The notice can still appear after you add a GitLab, Bitbucket, or Azure DevOps host to `sandbox.network.deniedDomains`, the setting that stops those API calls. In that case the message is shown but the call isn't made. Git commands that Claude Code itself runs aren't covered by the block and continue to reach the host.